**I saw `@beta_tool` above a plain function in someone's Claude project, and there was no `input_schema` anywhere. How does Claude learn the arguments?**

The decorator supplies the schema. `beta_tool` comes from the Anthropic Python SDK, and it converts an ordinary function into a runnable tool for the tool runner, the beta feature at `client.beta.messages.tool_runner()` that drives the tool loop. The input schema, which is the JSON Schema describing the arguments that Claude should pass, is derived from the function's signature:

```python
import json

from anthropic import beta_tool


@beta_tool
def list_calendar_events(date: str) -> str:
    """List all calendar events on a given date.

    Args:
        date: Date in YYYY-MM-DD format.
    """
    return json.dumps({"events": []})
```

That is why the project has no hand-written `input_schema` JSON for such tools.